**Does adding `gatewayInternalNetworks` affect our other gateways?**

*We run one Claude apps gateway on a public block we own and another on a 10.x address. I worry that declaring the public block turns the setting into an exclusive allowlist and breaks the second one.*

The key changes nothing for other gateways. This managed setting, read by Claude Code v2.1.268 or later, lets `/login` accept a gateway inside a public IPv4 block you list when the developer connects from that same block. Sign-in to your gateway on a private address works as before, with no entry needed, and listing a private range would break validation. The setting doesn't loosen the general rule either: sign-in to a gateway on a public address outside every listed block is still refused.